**Q: After my code runs a tool Claude asked for, do I just send the output as a plain new user message? (Claude API, Python.)**

It needs more structure than that. Append Claude's previous response as an assistant message, then add a user message containing a `tool_result` block tied to the call's id. Call the API again with the same `tools`. Here `response` is the first reply, `tool_use` is its `tool_use` block, and `result` is your tool's output:

```python
messages += [
    {"role": "assistant", "content": response.content},
    {
        "role": "user",
        "content": [
            {"type": "tool_result", "tool_use_id": tool_use.id, "content": result}
        ],
    },
]
followup = client.messages.create(
    model="claude-opus-5-6",
    max_tokens=1024,
    tools=tools,
    messages=messages,
)
final_text = next(block for block in followup.content if block.type == "text")
print(final_text.text)
```

Claude's final answer arrives in a `text` block.